**Continuing a terminal conversation outside the terminal**

A conversation started in the Claude Code CLI is not confined to the command line. Someone who wants the same conversation history in their editor can use the Claude Code extension for VS Code, because it shares that history with the CLI. Someone who would rather pick up the saved conversation, called a session, in an app can use the desktop app, which is able to resume CLI sessions.